A freelance translator expects her quarterly tax estimate to rest on a proper profit report. The output instead calls the figure an estimate assembled from invoices and expenses, and she asks why.

She uses Zoho Books, whose connector has no report endpoints according to the tax-season-organizer skill in Anthropic's Small Business plugin. The skill therefore builds the number from document lists. Claude calls `list_invoices` for January 1 through the quarter end with `response_option=3`, which gives the summed `total`, and `list_expenses` for the same range, summed on `total`. Income minus expenses is the net figure. The output labels it an invoiced-and-recorded estimate, not a P&L (profit and loss report), and the accountant confirms the basis.

`get_organization` supplies `country_code`, `currency_code` and `fiscal_year_start_month`. These serve the year-to-date dates and the skill's Step 0 country check, which runs first because the skill covers US federal tax.